Readers of a company digest can see a trend at once when it is charted. To show customer sentiment over four weeks, features shipped each week, or the pipeline split by stage, the user continues the conversation with Claude after the newsletter artifact exists and lists the visuals wanted. The request can specify that comparisons appear as bar charts and trends as line charts, drawn with Chart.js. Tables and other visual elements can be requested as well.